**Moving a workload between platforms can change the processor**

If a team migrates its Claude traffic from `api.anthropic.com` to Amazon Bedrock, responsibility as data processor passes from Anthropic to the cloud provider. The same shift happens with a move to Claude Models on Google Cloud (Google managed), and in both cases the provider's own retention and compliance documentation describes the equivalent controls. A migration to Claude Platform on AWS, Claude in Microsoft Foundry or Claude Models on Google Cloud (Anthropic managed) leaves Anthropic in the data processor role, just as on the Claude API.